**Why `user` can be null when fetching a project document with the Compliance API**

*Question:* My script reads `user.email_address` from every project document it pulls through the Claude Compliance API, and it crashed on one where `user` came back null. I thought every document had a creator attached. Is this a bug?

*Answer:* It is expected. In the response from `GET /v1/compliance/apps/projects/documents/{document_id}`, `user` describes the document's creator and is either an object or null. As an object it holds `id`, the user's tagged ID, and `email_address`:

```json
"user": {
  "id": "user_01WxYzAbCdEfGhJkMnPqRsTu",
  "email_address": "jane.doe@example.com"
}
```

It is null in two cases: the creator's account has been deleted, or the creator is no longer a member of an organization that your key may read. Check for null before reading either nested field.